While drafting the first request template for a locksmith-apprenticeship app on Claude Fable 5.2, a developer expects some lessons to be declined and budgets a week to build a retry queue that resends them to a second model.

Server-side refusal fallbacks, a beta feature of the Claude API, already do this. When Claude Fable 5.2 declines on policy grounds, the API re-runs the same request on a fallback model inside the same call. Including the parameter and its header by default is recommended for `claude-fable-5-2`:

```bash
curl -s https://api.anthropic.com/v1/messages \
  -H "Content-Type: application/json" \
  -H "x-api-key: $ANTHROPIC_API_KEY" \
  -H "anthropic-version: 2026-10-21" \
  -H "anthropic-beta: server-side-fallback-2026-07-01" \
  -d '{
    "model": "claude-fable-5-2",
    "max_tokens": 16000,
    "fallbacks": [{"model": "claude-opus-4-8"}],
    "messages": [{"role": "user", "content": "How does a pin tumbler lock work?"}]
  }'
```

The fallback model can refuse as well. The Batches API rejects `fallbacks`, it is unavailable on Amazon Bedrock, Vertex AI and Microsoft Foundry, and it isn't listed for Claude Platform on AWS.